Two deployments share an agent in Claude Managed Agents, one with a schedule and one without, and the agent is then deleted. The scheduled one is archived when its next scheduled run comes around, while the other gets no automatic archival. Archiving an agent, by contrast, archives its deployment, as does archiving the deployment directly. The beta webhook that reports the archival is `deployment.archived`.